`docker compose logs migrate cma-server` is the command that shows the server log of a self-hosted Claude Managed Agents server running on Docker Compose. Its Kubernetes counterpart uses `kubectl` with a label selector for the server role. When risk detection doesn't work, run the one that matches your deployment and search the output before you restart the server.

Docker Compose:

```bash
docker compose logs migrate cma-server
```

Kubernetes:

```bash
kubectl -n cma-server logs -l anthropic.com/role=server --tail=-1 --prefix
```